Claude for Legal gained a gallery of artifacts, according to an entry in Anthropic's Claude changelog titled "Claude for Legal gets a gallery of artifacts." Artifacts in this setting are interactive tools, such as trackers and dashboards. The ones in the gallery are built for specific legal tasks. The changelog files the announcement under the product Claude, the feature Artifacts and the department Legal.